At a pharmacy software vendor, a developer is validating incoming prescription records on a test system. Each record has one field for its current state and another for what kind of request it is, and he needs the allowed words for both.

In FHIR these records are MedicationRequest resources, and the fhir-developer-skill in Anthropic's anthropics/healthcare repository lists both value sets. MedicationRequest.status takes:

`active | on-hold | cancelled | completed | entered-in-error | stopped | draft | unknown`

MedicationRequest.intent takes:

`proposal | plan | order | original-order | reflex-order | filler-order | instance-order | option`

There are eight values in each list. The skill counts `status` and `intent` among the required fields of MedicationRequest in FHIR R4, along with `medication[x]` and `subject`. His validator should therefore return `422 Unprocessable Entity` when either field is missing and also when it holds a word outside its list.